`stop_details` is an object that the Claude Messages API includes in refusal responses, meaning responses with `stop_reason: "refusal"`. It identifies the policy category that triggered the refusal. The object accompanies refusals on every model, and it arrives in addition to the usual response fields such as `content` and `usage`.